**Q: I put a nicely formatted tab summary in the return value of `list_tabs`, expecting the model to use it. Is that how it learns about tabs?**

That return value never reaches the model. In the Anthropic TypeScript SDK's beta browser toolset (`browser_toolset_20260801`), what `new_tab`, `switch_tab` and `list_tabs` return is not shown to the model. It reads the `browser_state` block instead.

Put your effort into the driver's `browserState(ctx)` constructor option, which is the driver's report of the browser and which the SDK calls after every call. That report should list every open tab, with exactly one of them truthfully marked `active`.